**For years our Bedrock script printed a region warning and carried on. If we keep ignoring it, will `anthropic` 1.x still run it?**

No. On 0.x of the `anthropic` Python SDK, a Bedrock client with no configured region warned and fell back to `us-east-1`. In 1.x that fallback is gone: `AnthropicBedrock()` and `AsyncAnthropicBedrock()` raise `ValueError` at construction when no region can be found.

The warning you've been seeing suggests the script had no region configured, so plan for the error. You can pass `aws_region=` to the client, set `AWS_REGION` or `AWS_DEFAULT_REGION`, or rely on the region configured for the boto3 session / `aws_profile`. Confirm which region the script should really use before choosing a value.